An analyst at a travel company receives an exported file of Instagram numbers from a colleague and hesitates before building a report on it. Is the data current? What does each metric actually mean? Are the fields and permissions in order?

Checks like these belong to instagram-insights-data-quality, a skill in the Instagram Insights – Automations.app plugin on the Claude marketplace. Its listing says it validates five things: Instagram Insights exports, authorized API fields, permissions, freshness and metric definitions. Freshness addresses her question about how current the numbers are, and metric definitions addresses what they mean.

Validation of this sort applies to the plugin's own inputs, since its nine read-only skills work from authorized exports or data already available in the user's host. The analyst gets the skill by adding the plugin with "Add to Claude" on its marketplace page.